Atlassian's Rovo MCP Server, the server behind the Atlassian connector for Claude, is described in its Claude marketplace listing as helping teams "tap into structured enterprise knowledge wherever they work." The listing adds two claims about how it does this. It preserves data privacy, and it leverages the Teamwork Graph foundation, which belongs to Atlassian and which the listing characterizes as open and interoperable.